In a Claude API request, `inference_geo` is the parameter that lets a developer say where model inference, the running of the model on the request, takes place. It belongs to the data residency controls that Anthropic added to Claude Platform on February 5, 2026. One option announced that day was US-only inference. That option was priced at 1.1x and was offered for models released after February 1, 2026, so its availability depended on the model's release date.